**Showing several participants at once in a Windows Zoom video app**

To display the local camera and remote participants together, an app built on the Zoom Video SDK for Windows creates as many windows or panels as there are users, for example with `CreateWindow(...)`. It then calls `subscribeWithView` on each user's canvas, passing that user's own window handle:

```cpp
myself->GetVideoCanvas()->subscribeWithView(selfVideoWindow, ...);
user1->GetVideoCanvas()->subscribeWithView(user1Window, ...);
```

This rule, one window handle (HWND) for every user, comes from the `video-sdk/windows` skill of the partner-built Zoom plugin in the anthropics/knowledge-work-plugins repository.